Any attendee can open and record the MCP Governance Working Group's meetings because a project account, not an individual, issues the invites. Known agenda items appear 48 hours or more in advance in `#governance-wg` on Discord, published by the group's Leads. The meeting in question is the Model Context Protocol group's Working Session, an hour each month set aside for documentation work, coordinating members and planned deliberation.